**Finding out how an agent was configured when the work began**

After editing an agent's instructions on Tuesday, a quality engineer at an education startup needs to know which setup a Monday thread was created with. He was about to dig through old commits to reconstruct it.

The thread record already holds the answer. In the Claude API's beta Managed Agents endpoints, a session thread (an execution thread within a session) has an `agent` field containing the resolved agent definition for that thread. It is a snapshot taken at thread creation time.

His parser should look at `agent.type` first, because the field has three shapes. `"agent"` is a definition with an `id` and `version`. `"advisor"` is a model that the session's primary thread may consult mid-turn. `"inline"` is an agent with no Agent resource, so it has neither `id` nor `version`. The Archive Session Thread endpoint returns this field in its response.